A trainer running an online workshop through a custom Zoom Meeting SDK app splits everyone into small groups and plans to hop into one of the groups herself. Her developer wonders whether anything could go wrong if the main room ends up empty for a while.

It could. The breakout-rooms reference in the Zoom plugin's meeting-sdk skill, in the anthropics/knowledge-work-plugins repository, warns about a session timeout: if no participant remains in the main session while breakout rooms are running, the main session may close after a timeout.

The reference's remedy is to make sure at least one participant stays in the main session. That participant can be the host or a bot. So the trainer either remains in the main session during group work, or the developer arranges for a bot to stay there while she visits the smaller rooms.